**Q: My understanding is that the rolling cache marker in the commerce-agents reference agents never gets saved into the stored conversation. Is that correct?**

Yes. In the anthropics/commerce-agents reference agents, the rolling marker is the cache breakpoint on the newest persisted message, and it is applied by this call from `commerce_common/prompt_assembly.py`:

```python
build_request_messages(messages, rolling_breakpoint=...)
```

The function marks the last persisted block on the outgoing request only. The next call then reads the earlier rounds from cache, search payloads included. The `commerce-prompt-caching` skill lists persisting the marker into the stored conversation among the things that break a cache hit, since the conversation would then gain one marker per turn.